The developer of a construction-estimate tool copies an example that puts a revision label on the company's own costing guide but none on Anthropic's spreadsheet helper. She concludes that the label is mandatory for one and forbidden for the other.

Both conclusions are wrong. In Claude Managed Agents, every entry in an agent's `skills` array accepts an optional `version`, whether its `type` is `"anthropic"` (a pre-built skill) or `"custom"` (one created through the Skills API). The value is `"latest"` or a specific version number, and omitting it means `"latest"`. The example can be turned around and keeps its meaning:

```json
[
  {"type": "anthropic", "skill_id": "xlsx", "version": "latest"},
  {"type": "custom", "skill_id": "skill_abc123"}
]
```

Both entries resolve to the latest version. If she wants a particular revision of either skill, she sets `version` to that version number.